Code that sets `speed` to `"fast"` for Claude Opus 5.5 works on the Claude API yet fails against a standard deployment of that model in Microsoft Foundry. The model's ability to run faster does not help, because on Foundry an unsupported `speed` value is an error for the deployment receiving it. Removing `speed` and sending the request to a `claude-opus-5-5-fast` deployment, in place of the `claude-opus-5-5` one, gives fast mode.